A Go program that drives a tool-calling conversation with the Claude API one response at a time needs a step call and a completion signal. The SDK's beta tool runner provides both: `runner.NextMessage(ctx)` returns a message and an error, and the message is `nil` once the conversation has finished. The runner comes from `client.Beta.Messages.NewToolRunner`, shown here with Claude Opus 5.6, an existing `getWeather` tool and a limit of 10 iterations.

```go
params := anthropic.BetaToolRunnerParams{
	BetaMessageNewParams: anthropic.BetaMessageNewParams{
		Model:     anthropic.ModelClaudeOpus5_6,
		MaxTokens: 1024,
		Messages: []anthropic.BetaMessageParam{
			anthropic.NewBetaUserMessage(anthropic.NewBetaTextBlock("What's the weather in Boston?")),
		},
	},
	MaxIterations: 10,
}
runner := client.Beta.Messages.NewToolRunner([]anthropic.BetaTool{getWeather}, params)

for {
	message, err := runner.NextMessage(ctx)
	if err != nil {
		log.Fatal(err)
	}
	if message == nil {
		break // conversation complete
	}
}
```